A Specification Enhancement Proposal (SEP) is the primary mechanism for proposing a major change to the Model Context Protocol (MCP), and each one can hold one of eight statuses. The eight are Draft, In-Review, Accepted, Final, Rejected, Withdrawn, Superseded and Dormant. Draft and In-Review describe stages of review, while Accepted and Final differ in whether the reference implementation is done. Rejected, Withdrawn, Superseded and Dormant cover proposals that were turned down, pulled by their author, replaced by a newer SEP, or closed without a sponsor.